A property-management assistant serves many landlords, each paying for their own Claude usage. During testing, a lookup bug matched a request to the wrong landlord's record. The team wants such a bug to be unable to charge anyone wrongly.

Linked billing, under the beta Claude Platform OAuth, has a setting for this. By default, operator-only authentication lets the app's operator service account bill any linked customer by naming their user profile, so a wrong name means a wrong bill. Once every customer's requests use their own OAuth access token, the team can turn this default off with **Disable operator-only tokenless authentication** in the Claude Console.

From then on, only a customer's own access token can bill them, and a bug that names the wrong user profile can't bill the wrong landlord. The trade-off is that every customer's requests then depend on token refreshes.